A developer trying to speed up a Claude-powered sales-lead researcher changes one request setting and launches the whole eval. Every case comes back as zero. The server had rejected the setting, and the runner buried the error under retries.

The `/claude-api hillclimb` workflow, which reruns a fixed eval after each change, guards against this with a premise probe. It applies when the round changes a config-surface lever rather than prompt content: a model parameter, a tool config, `effort`, or anything validated server-side at create or call time.

Run one case first and confirm that the lever is accepted. Where the response exposes the value, also confirm that it is echoed back. A loud validation error on that single case is the cheap outcome. The expensive one is a runner that degrades the config error into retries or scored zeros and runs the full set anyway.